Claude, Anthropic's AI assistant, can be used on a work project to pull in data from the tools a person's team uses. With that data at hand, the person can see what to prioritize and narrow the project's scope. The Claude 101 course on Claude Academy gives this as an example of collaborating with Claude at work.